Unit tests for a shipping broker's security reconciler need fixtures that should stay silent. These are the Match verdicts of the Security posture daily check (Claude Platform Compliance API), which compares each control's newest stored activity with its response entry and treats a `null` `state` as `in_force`.

- `attested`, `changed`, or `renewed`: `created_at` equals `attested_at`, `state` is `in_force`, and `status` pairs with the activity's value.
- `cleared`, or no activity: `attestation` is `null`. A `failed` `status` with a `null` `current_value` instead means that the store lacks a `control_failed` attestation, which is Look into.
- `lapsed` with `completed` or `control_failed`: `attestation` is `null`.
- `lapsed` with `accepted_risk`: `attestation` is `null`, or has the earlier activity's time with `state` `check_passing` or `setting_changed`.

A Match calls for no action, so each fixture should assert that no alert fires.